Code execution features that are billable need to run on requests paid for by your own organization when your app uses Linked billing. That beta Claude Platform OAuth feature lets you pick, per Claude API request, whether you or the linked customer pays. For billable code execution, pick yourself, because a request that bills a customer can't use it and is refused with a 400. Paying yourself isn't an option if Anthropic has limited your organization to billing customers.